**Our team keeps all its meeting notes in OneNote. I assumed Claude could read them since OneNote is part of Microsoft 365, but it keeps erroring out. What gives?**

OneNote isn't a supported file type in Claude's Microsoft 365 connector. With a work or school account, notebooks do appear in SharePoint search results, because they're ordinary files in your libraries, which makes them look available. Claude can't open them, though, and an attempt to read one returns a "mime type 'application/msonenote' is not allowed" error.

The workaround is to export the OneNote pages or sections you need to Word or PDF and keep the exported files in the same library. Claude can read both of those formats.